**Q: Is there a checklist of instructions worth considering for how a Managed Agents workflow run behaves internally?**

Four kinds of system-prompt lines are worth weighing for a dynamic workflow run in Claude Managed Agents (beta):

- **Second look:** another agent reviews every item when a miss is costly.
- **Failed agents:** one failure doesn't fail the run, and the item is listed as not covered.
- **Date and time:** the workflow takes the current time and gives it to every agent, since a run's agents don't know it.
- **Time limit:** the run gets a lifetime shorter than the 24-hour default.

They take effect because the agent writes the workflow from what its prompt says. Add only the ones the job calls for, and phrase them in your agent's terms, such as repositories or sources instead of contracts.